**The `format` keyword in Claude Agent SDK schemas**

`format`, as in `"format": "email"`, is accepted in a Claude Agent SDK structured output schema, the JSON Schema describing what an agent must return. It counts only as an annotation: the SDK's validator doesn't enforce it, so a string isn't checked against the named format. Versions before v2.1.205 were different and treated any schema containing `format` as invalid. The Python schema below uses the keyword.

```python
schema = {
    "type": "object",
    "properties": {
        "contact": {"type": "string", "format": "email"},
    },
    "required": ["contact"],
}
```